For tracking and managing eDiscovery jobs from Claude, the tools are `get_jobs`, `manage_job` and `list_job_templates`. Productions are handled through `create_production` and `list_productions`. Saved searches have `manage_saved_searches`, and tags and coding forms have `list_tags` and `manage_coding_forms`. These eight tools are published in the Claude marketplace under the Epiq Discover listing, which serves the Epiq Discover platform.